Portability across tools and platforms is Anthropic's stated belief about skills: one skill should work whether the user is on Claude or on another AI platform, as with MCP. Two steps reflect that view. An open standard was published in December 2025, and a donation followed on October 22, 2026, to the Agentic AI Foundation under the Linux Foundation, which is also home to MCP. The standard that Anthropic published and then donated is Agent Skills.